**Glossary: Microsoft Entra token claims that matter to the Claude API**

In Workload Identity Federation, an Azure workload presents an Entra-issued JWT to Anthropic and receives a short-lived access token if a federation rule matches the JWT's claims. Decoding a token reveals the claims below.

**`ver`**: The token version. An audience app registration (the Entra registration that represents the Claude API) configured with `api.requestedAccessTokenVersion: 2` yields v2.0 tokens. When `requestedAccessTokenVersion` is unset, which can be the case on an existing registration that you reuse, Entra issues v1.0 tokens and this claim reads `1.0`.

**`aud`**: The application that the token is addressed to. For v2.0 it is the audience registration's client ID. For v1.0 it is an identifier URI, for example `api://<APP_ID>`. The rule's `audience` field must reproduce the decoded value exactly or the exchange fails. Pinning it makes the rule reject tokens that were issued for other applications.

**`azp` and `appid`**: Two names for the calling identity's client ID. A v1.0 token uses `appid` in place of `azp`, and no token contains both. A rule never passes if it matches on an absent claim, so matching `azp` turns away every v1.0 token.

**`tid`**: The tenant ID. The issuer URL registered with Anthropic already pins the tenant, so `claims.tid` is defense in depth. It guards against configuration drift if someone edits the issuer record later.

**`oid`**: The managed identity's object ID. Match on it to select one workload, because `audience` and `tid`, separately or in combination, do not identify a specific one.